A grocery delivery startup wants its staging experiments billed apart from live traffic, with different API keys for each. The platform lead worries that a second organization means setting up employee sign-in and user provisioning all over again.

A Claude Enterprise parent organization fits this arrangement. One parent can have many linked claude.ai and Claude Console organizations, such as one for production and one for staging. The linked organizations share identity, SSO (single sign-on), and SCIM (user provisioning). Each keeps its own billing, members, projects, and API keys.

The startup therefore places both environments beneath the same parent: identity is centralized, while staging has its own bill, member list, and keys. The parent itself carries no workloads and doesn't appear in Claude Console, which shows only the Claude Console organizations linked beneath it.